**We're pinned to Terraform 1.4 and AWS provider 4. Can I loosen things in the EFS storage file so it runs on those?**

No. The Terraform file for Enterprise Frontier Safeguards (EFS, in beta) customer-owned storage on Amazon S3 must not be edited, and both of your pins are too old. It needs Terraform 1.5 or later, with version 5 or 6 of the AWS provider.

Once your versions qualify, apply the file with the commands from the Claude Console's **Connect storage** dialog, which already contain your values. Read the plan before typing `yes`, and stop if the first plan would destroy anything. A successful run ends with `Apply complete!` and lists outputs that include the bucket's name, its region, and the KMS key's ARN.